`readOnly` in the Java and PHP SDKs, `ReadOnly` in C# and Go, and `read_only` in the response JSON are the same flag on a Claude Tag Bundle credential. A value of `true` means the Claude Tag API can neither update nor delete the credential, as with types that the API can't add. A Bundle's list also includes credentials that people added elsewhere, such as in claude.ai. The API is a beta for Claude Enterprise organizations only.